`go get github.com/anthropics/anthropic-sdk-go/v2` is the second of two steps in upgrading Anthropic's Go SDK to 2.0.0, the first release on Claude API version `2026-10-21`. Before running it, change every import of `github.com/anthropics/anthropic-sdk-go` and its packages so the path starts with the `/v2` form:

```go
// Before
import "github.com/anthropics/anthropic-sdk-go/option"

// After
import "github.com/anthropics/anthropic-sdk-go/v2/option"
```

Code calling Claude 4.6 or lower models on Amazon Bedrock should stay on its current SDK version.